**I'm pretty new to Claude. I tried connecting my work Slack and got told "This corporate identity belongs to an Enterprise that manages access through their own Claude account." What do I do now?**

Sign in to your organization's Claude account and make the Slack connection there. If you don't have a Claude account in your organization, contact your admin for access.

The message appears because your company's Claude Enterprise organization has turned on "Restrict verified-domain connectors to your enterprise." With that setting on, supported services that use an email address on the company's verified domains can be connected only from Claude accounts inside the organization, and you tried from an account outside it. Your admin isn't notified about the failed attempt, so you need to reach out yourself.